Farid wants to know how much of each model request in Claude Code is served from the prompt cache. He started his mod by copying an ordinary `async` handler, the kind he uses for tool calls.

The `turn.step` event, which fires when Claude Code is about to send a request to the model, needs a different shape. Because the event streams, its hook (the JavaScript handler) must be an async generator:

```javascript
on('turn.step', async function* ($, e, next) {
  const result = yield* next(e)
  if (result.usage) {
    $.ui.log('cache read ' + result.usage.cache_read_input_tokens + ' · wrote ' + result.usage.cache_creation_input_tokens)
  }
  return result
})
```

`yield* next(e)` forwards the response as it streams and evaluates to the finished result. The `if` skips results that report no token counts. Claude's response streams as usual, and after each request a dim transcript line gives the tokens read from and written to the cache.